**I keep seeing people say they "hit the limit" in Claude, but they seem to describe different problems. Is there more than one limit?**

There are two kinds, and they work differently. Usage limits govern how much you can interact with Claude over a period of time; when you reach one, you wait for it to reset. Length limits concern the context window, meaning the amount of information Claude can work with inside a single chat. One is measured across time and the other within a conversation. Someone waiting for a reset has run into a usage limit, while someone whose single chat holds more than Claude can take in at once is dealing with a length limit.